**Context and Scheduled tasks in the Overview pane**

The **Context** tab, next to **Threads** in a Claude Code project's Overview pane, holds two kinds of files: the files and folders you added, and the files produced by threads, the sessions Claude starts for each task. **Scheduled tasks** is reached differently. You select it from the **+** after the tabs, and it lists the cloud scheduled tasks that Claude set up from this project. Projects are in public beta on Pro, Max, Ultra, Team, and Enterprise plans.